A recruiting tool sends Claude a job description and three résumés in one request. The developer only wants pointers into the résumés, so his plan is to turn on source references for those three and leave the job description's document block as it is.

That plan doesn't fit how citations work on the Claude API. The feature, which returns the passages supporting each claim, requires `citations.enabled=true` on each document, and a request can't mix documents that have citations enabled with documents that don't. All four `document` blocks need the setting. In the Python SDK, each block includes:

```python
"citations": {"enabled": True},
```

If his code assembles document blocks in several places, every one of those places has to add this field for requests that use citations.